While building a reading-list panel for her newsletter subscriptions, Aisha started writing code to dump the list into a JSON file so that the saved items wouldn't be lost. She was working in the email-agent demo of the anthropics/claude-agent-sdk-demos repository, where that file isn't needed.

The demo's UI State and Components System stores UI state persistently in SQLite. The backend's DatabaseManager provides that storage, and the UIStateManager above it handles database operations for UI state.

Aisha can drop her file-writing code and save from inside an action or listener through the context object:

```typescript
// Set/update UI state
await context.uiState.set(stateId, newState);

// Get UI state
const state = await context.uiState.get<MyState>(stateId);
```

The stored data can also be fetched over HTTP with `GET /api/ui-state/:stateId`, and `GET /api/ui-states` lists all UI states.